A graduate student named Tomasz is writing code that carries out browser actions for a library catalogue project. An action arrives with two numbers for a position, and he needs to know what they are measured from: the whole monitor, the full scrolled page, or the visible area.

They are measured within the visible area. The Claude beta Messages API calls this shape `BetaBrowserCoordinateTarget`, a point in the browser viewport expressed in viewport pixels. The frame is the same one that a full-viewport screenshot uses. The object has three fields: `type`, which is `"coordinate"`; `x`, the pixels from the viewport's left edge; and `y`, the pixels from its top edge. Each number has a minimum of 0, so negative values are out of range.

```json
{"type": "coordinate", "x": 64, "y": 200}
```

This example point sits 64 pixels from the left edge and 200 pixels below the top.